Because one company, Anthropic, runs both the first-party Claude API and the offering sold through AWS Marketplace, most new features cross over with no extra integration work. A developer on the AWS side can stream over SSE, submit batches, reuse uploads with the Files API, run code in Anthropic's managed sandbox through the code execution tool, and use every tool use capability. Claude Platform on AWS calls this full feature parity, subject to the exceptions in its feature limitations.